On Monday morning, Keiko finds that the podcast transcripts in her company's tables are out of date, and one column is coming back blank. She did not build the pipeline and doesn't know where to look first. The Pixeltable plugin in the Claude marketplace includes a specialist agent named the Debugger for this problem. It diagnoses Pixeltable pipelines that are failing or stale, and it uses two methods: CLI inspection, which works through the command-line interface, and SDK validation, which works through the software development kit. Keiko asks for help in plain words. An example request for the Pixeltable plugin fits her blank column closely: "debug why my computed column returns empty results". The Debugger is one of two agents in the plugin, alongside the Pipeline Architect.